**Q: What is Assembled, and how does it use Claude?**

Assembled is a support operations platform, meaning software that helps companies run their customer support. It relies on Claude for Assembled Assist, its omnichannel AI agent and copilot. Assist coordinates human support agents in partnership with AI agents instead of replacing the humans, with the aim of delivering better customer experiences while reducing cost and complexity. Anthropic's case study of Assembled names Brooks, Warner Brothers, Robinhood and Stripe among the industry leaders that use the platform to deliver support at scale.